A shared spreadsheet at an escape-room booking startup asks teammates to jot down whenever they open the Claude web console. Half the team forgets.

For that one event, a record already exists. The startup uses Claude Models on Google Cloud (Anthropic managed), the Claude API run by Anthropic through a Google Cloud project, and Cloud Audit Logs records its activity under `claude.googleapis.com`. Admin Activity logs, one of the two log types, are always on, so nothing has to be enabled. They show when someone opens the Claude Console. They also cover the encryption key routes and some other organization-level routes that the IAM permissions page doesn't list.

The limit matters before anyone deletes the spreadsheet's "what I did" column: these logs can miss what a person does after opening the Claude Console. Recording those changes takes the Compliance API's Activity Feed.